To start building multiplayer agents, meaning AI models that work with many different people at once, Anthropic suggests using Claude Tag or agent teams in Claude Code. The habits it recommends for such teams have long been familiar from human teamwork: a strong north star goal, well-defined roles, good documentation, a common quality bar and space to learn from mistakes. Anthropic's view is that adding agents makes skipping these habits even more important to avoid. Both points close its June 24, 2026 article "Building effective human-agent teams."